**The cache and thinking cost of rewriting async calls**

An analytics assistant holds long conversations with cached prompts and slow database queries. After the developer rewrites old "query running" replies into finished results, she sees cache reuse drop and wants to know how far back the damage goes.

In the Claude Messages API, that rewrite turns async tool calls into ordinary calls, and it edits `messages`. The edits invalidate the prompt cache from the first edited message on. A query near the start of the conversation therefore affects more than one near the end. If the wait tool is also removed from `tools`, the cache is invalidated from the start.

Responses with thinking blocks add a second risk: the edits can fail the prefix check. She removes the wait tool only when the error's fix says to, and when a fix names one call, she edits that call alone.